One hour, 24 hours and 72 hours are the rough markers for an on-call runbook covering Enterprise Frontier Safeguards (EFS) customer-owned storage on Amazon S3, a beta feature. When Anthropic has been unable to write Sealed Safety Data for more than about an hour, notify your Anthropic account team immediately. Up to 24 hours is the grace period, after which requests to the workspace might be refused. About 72 hours from sending is when Claude Platform's unrecovered data is deleted. Claude Platform on AWS can delete it sooner, so report any failure there the moment you see it.